**One mailbox or every mailbox: reading mail with Zoom's classic scopes**

How much mail an app must read decides which classic Zoom OAuth scope fits. If it only reads the user's own mailbox content, the scope is `mail:read`. If it reads the content of all mailboxes under the account, along with account-level settings, the scope is `mail:read:admin`. The Zoom plugin for Claude describes the two in these terms under Mail in `classic-scopes.md`.